An immigration clinic professor fears that an AI tool will smooth over gaps in a client's story with details that sound right but were never said. She wants to know what a student's asylum declaration would contain when the notes are thin. The `/legal-clinic:draft` skill in Anthropic's claude-for-legal repository addresses this in its drafting step. It tells Claude to work from the clinic's practice-area template, fill in what the case facts support, and leave placeholders explicit, never filling them with plausible-sounding invention.

Legal statements get similar treatment. Wherever the draft makes a legal assertion, the skill has Claude mark it as a hypothesis for the student to verify, not a conclusion that the draft guarantees. Her student would start with:

```
/legal-clinic:draft asylum-declaration
```

The result shows its gaps openly, and the student researches each marked assertion.